**The more cost-effective way to improve visual results**

Two levers can improve results on a visual task such as replicating a frontend design: relying on the model's thinking, or giving the model tools. With Claude Opus 5, tool use is the more cost-effective of the two when compared with thinking alone. The helpful tools support iteration, so that Claude Opus 5 can analyze an image, crop it, and check its own work visually. Its vision results are best in that setup.